Every weekend, a museum's cataloging system submits thousands of artifact descriptions to Claude as one large job. Its developer wants curators to be able to stop a job that was started by mistake, without letting them submit new jobs or remove old ones.

Claude Platform on AWS allows this split because each Message Batches operation has a separate AWS IAM action under the `aws-external-anthropic` prefix:

```text
POST   /v1/messages/batches              CreateBatchInference
GET    /v1/messages/batches              ListBatchInferences
POST   /v1/messages/batches/{id}/cancel  CancelBatchInference
DELETE /v1/messages/batches/{id}         DeleteBatchInference
```

The curators' role gets `ListBatchInferences` to find the job and `CancelBatchInference` to stop it. The scheduler's role holds `CreateBatchInference`, and a cleanup role holds `DeleteBatchInference`. The list action is plural, while the other three are singular. CloudTrail records all four as Data events, meaning high-volume data-plane operations.